**What does the full pagination loop for organization members look like in the Go SDK, and where do errors show up?**

For the Claude Platform Admin API, which manages your Anthropic organization, the Go SDK offers `ListAutoPaging`. It returns an iterator that you advance with `Next()` and read with `Current()`, and it fetches more pages as needed.

```go
users := client.Beta.Organization.Users.ListAutoPaging(ctx, anthropic.BetaOrganizationUserListParams{Limit: anthropic.Int(10)})
for users.Next() {
	user := users.Current() // ...
}
if err := users.Err(); err != nil { /* handle */ }
```

Errors are read from the iterator after the loop, through `users.Err()`. Keep that last line, since `ListAutoPaging` hands back only the iterator and `Err()` is where this pattern checks for failure. The `client.Beta.Organization` accessor is available in SDK releases from August 26, 2026 on.